An OAuth app set to **Test users only** (the **Who can link** value on its **Settings** tab in the Claude Console) needs preparation before you deploy sign-up from your connector, part of the Signing in with Claude beta. Add the test account's email address to the **Test users** list. Show the Claude sign-in button only to test users, for example by checking a cookie. Make sure your login page recognizes the browser as a tester's. Without the gating, everyone who visits the login page sees a button that fails for them.